A parent setting up an M5Stack handheld for his daughter knocks the cable loose halfway through the firmware write, and now the device will not start. The m5-onboard skill in Anthropic's cwc-makers plugin warns against unplugging during FLASH, especially on native USB, because a mid-flash disconnect leaves the internal flash in an inconsistent state. The damage is usually recoverable without opening the case. The mask ROM is built into the silicon and survives a corrupted flash as long as the USB PHY is intact. It is usually reachable by pressing BtnG0 alone on the back, or by doing the full BtnG0+BtnRST download-mode sequence. Recovery is to re-run `m5-onboard go`. That command is idempotent, so it re-enters download mode, flashes again and pushes the apps again.